**Q: We're building on Zoom's Cobrowse SDK with help from the Zoom plugin for Claude. I assumed keeping certain customer fields out of an agent's view is done by setting up selectors. Is that right?**

Yes. The partner-built Zoom plugin, found in Anthropic's knowledge-work-plugins GitHub repository, covers this in the privacy masking example of its cobrowse-sdk skill. The example says to configure masking selectors for sensitive customer fields so that agents cannot view the protected values. It calls this practice privacy masking.

The example is short and shows no selector syntax or code. It points instead to two other references, titled "Features (official)" and "Get Started". The file is `partner-built/zoom-plugin/skills/cobrowse-sdk/examples/privacy-masking.md`.